**Why Cowork reports writes as blocked on a managed machine**

A Cowork user in the Claude Desktop app may see every file write reported as blocked, with the reason given as a path outside the connected folder or a protected location. This happens in sessions that ask before edits, where Cowork has no way to display the permission prompt. Cowork is built on Claude Code and normally pre-approves edits in its working folders through allow rules it provides itself. That pre-approval disappears when an administrator's managed settings include `allowManagedPermissionRulesOnly`, which is the key to look for.